"Where do I describe the arguments, and where does the logic go?" asks a developer who wants Claude to call exact arithmetic in a Ruby aquarium-dosing helper.

In the Anthropic Ruby SDK, a tool (code that Claude can call) takes two classes. The input class inherits from `Anthropic::BaseModel` and declares each field with `required`. The tool class inherits from `Anthropic::BaseTool`, names the input class with `input_schema`, and implements `call`. The argument of `call` exposes the fields as methods: `expr.lhs`, `expr.rhs` and `expr.operator`.

```ruby
class CalculatorInput < Anthropic::BaseModel
  required :lhs, Float
  required :rhs, Float
  required :operator, Anthropic::InputSchema::EnumOf[:+, :-, :*, :/]
end

class Calculator < Anthropic::BaseTool
  input_schema CalculatorInput

  def call(expr)
    case expr.operator
    when :+ then expr.lhs + expr.rhs
    when :- then expr.lhs - expr.rhs
    when :* then expr.lhs * expr.rhs
    when :/ then expr.lhs / expr.rhs
    else raise ArgumentError, "Unsupported operator: #{expr.operator}"
    end
  end
end
```

To have the tool run automatically, pass `tools: [Calculator.new]` to the beta method `anthropic.beta.messages.tool_runner`.